A freight broker's Java backend has one branch for out-of-retries failures, and it assumes that rate lookups already in progress will carry on. Sometimes they don't.

The lookups are scripts in a Claude Managed Agents session (beta, header `managed-agents-2026-04-01`) with async tools, where scripts act through tool calls. The failure is an `exhausted` error, a `session.error` event whose `retryStatus` (the Java name for `retry_status`) has the type `exhausted`. That type alone doesn't settle what happens, because the cause matters. Many such errors are stops, and most stops leave scripts open. These two aren't stops:

- The thread isn't allowed to run or to use its model.
- On a subagent's thread only, the Messages API can't accept an image, a document, a URL or a file.

In both cases the server ends the thread's scripts and closes their calls with `isError` set to `true`. The branch needs to consider both the cause and the thread.